Oskar's dashboard parser treats every field as plain text, and he is about to point it at the record of a service login stored in Claude Tag.

The example response of the Claude API's beta Get Bundle Credential endpoint, which returns one Bundle credential without its secret, shows that he needs several types:

```json
"allowed_hosts": ["api.example.com"],
"path_prefixes": ["/api/v1/"],
"read_only": false,
"last_used_at": null,
"created_at": "2026-12-09T18:00:00Z",
"updated_at": "2026-12-09T18:00:00Z"
```

`allowed_hosts` and `path_prefixes` are arrays of strings, even with one entry each. `read_only` is a boolean. `last_used_at` is `null` here, so his code has to accept a null. `created_at` and `updated_at` hold timestamps. Oskar updates the parser before calling `GET /v1/organizations/claude_tag/bundles/{bundle_id}/credentials/{credential_id}`.